**Q: Is there any Anthropic resource showing how people in a specific job use AI? I'd like to check before committing to a field.**

Look at the Anthropic Economic Index, which shows AI adoption patterns across hundreds of occupations. Its job explorer lets you investigate the occupations you're targeting.

It reveals which of two patterns people in a role follow. Augmentation means collaborating with AI as a thinking partner. Automation means delegating routine work to AI entirely. After looking up your target roles in the job explorer, you can ask Claude to help identify which skills will matter most as AI transforms that field.